**`/claude-api build-eval` and `/claude-api hillclimb` in Claude Code**

`build-eval` and `hillclimb` are two subcommands of the `/claude-api` skill that comes bundled with Claude Code, and each requires v2.1.259 or later. `build-eval` builds an eval set for your Claude-powered app. `hillclimb` iteratively improves the app against an eval that already exists. Type either one after the skill name at the Claude Code prompt:

```text
/claude-api build-eval
/claude-api hillclimb
```